A controller at a company that holds crypto tokens keeps the books in TRES Finance and works in Claude Code. She wants one place that covers everything about how the company's assets are costed, from choosing a method to cleaning up problems afterward.

The tres-cost-basis skill covers that ground. It belongs to the TRES Finance plugin for Claude Code, which handles blockchain accounting workflows, ledger management and transaction analysis. The plugin is published in the anthropics/claude-plugins-community GitHub repository, and the skill's instructions live at `tres-finance-plugin/skills/tres-cost-basis/SKILL.md`.

The skill describes itself as end-to-end: it manages cost basis calculation, strategy configuration, reevaluations, financial issue review and related operations in TRES Finance. It requires the TRES Finance MCP connector, so the controller needs that connector in place before Claude can carry out any of this work.